**Before and after: adding prompt caching to a C# help-desk bot on the Claude API**

A help-desk bot sends the same long product manual as its system prompt on every call through Anthropic's C# SDK. Prompt caching lets later requests reuse that repeated content, and it is requested with a `CacheControl` marker.

**Before**

```csharp
System = productManual,
```

This line is valid, since `System` is a `MessageCreateParamsSystem?`, a union that takes a `string` or a `List<TextBlockParam>`. To mark the prompt itself for caching, it has to become a text block that carries the marker.

**After**

```csharp
System = new List<TextBlockParam> {
    new() {
        Text = productManual,
        CacheControl = new CacheControlEphemeral(),
    },
},
```

**What matters in the rewrite**

The block is a regular `TextBlockParam`. Searching the SDK for `SystemTextBlockParam` leads nowhere, because no such class exists.

The collection is spelled out as `List<TextBlockParam>`. The implicit conversion to `MessageCreateParamsSystem` needs that concrete type, and an array literal in the same place won't convert.

The marker needs no arguments, because `CacheControlEphemeral` fills in `Type = "ephemeral"` itself. Its time-to-live property `Ttl` is optional and accepts `Ttl.Ttl5m` or `Ttl.Ttl1h`, for example `new() { Ttl = Ttl.Ttl1h }`.

**Confirming the result**

The response's `Usage` object carries the two fields that show whether the cache is being hit:

```csharp
Console.WriteLine($"created: {response.Usage.CacheCreationInputTokens}");
Console.WriteLine($"read: {response.Usage.CacheReadInputTokens}");
```

Logging both on successive calls shows tokens written to the cache and tokens read from it.